The Claude Platform web fetch tool is eligible for Zero Data Retention (ZDR), with restrictions that apply to Covered Models. Versions `web_fetch_20260209` and later are not eligible for Legacy ZDR or EFS ZDR by default, because they use dynamic filtering, in which Claude runs code over fetched content. Setting `"allowed_callers": ["direct"]` on the tool turns dynamic filtering off:

```json
{"type": "web_fetch_20260318", "name": "web_fetch", "allowed_callers": ["direct"]}
```